Chidi launches several Claude Code sessions from a shell script each morning and can't tell them apart afterwards. The same script passes two plugin folders after one `--plugin-dir` flag, and that line stopped behaving after a March 2026 update.

Both matters trace to Claude Code 2.1.76 (March 14, 2026). It added the `-n` / `--name <name>` CLI flag, which sets a display name for the session at startup. It also updated `--plugin-dir` to accept only one path, in order to support subcommands, so multiple directories require repeating the flag.

His corrected launch line looks like this:

```bash
claude --name billing-api --plugin-dir ./plugins/lint --plugin-dir ./plugins/deploy
```

The short form `-n billing-api` sets the same display name.